A translation platform has three services written by three teams, and each calls Claude on Amazon Bedrock through a different API. An engineer hopes that one shared header can tag every call with the right end customer.

No single location works. Under Enterprise Frontier Safeguards (EFS), which keeps retained prompts and responses in customer-controlled storage, each request names the end customer's project and its linked user profile, and the placement depends on the API:

| API | Where the project ID goes | Where `user_profile_id` goes |
| --- | --- | --- |
| `Converse` | Body, as `projectIdentifier` | `additionalModelRequestFields` |
| `InvokeModel` | `X-Amzn-Bedrock-ProjectIdentifier` header | Body |
| Messages | `anthropic-workspace-id` header | Body |

The streaming version of each API follows the same rule as its non-streaming form. Code that uses an AWS SDK supplies the project ID as `projectIdentifier`. The engineer writes a small helper per API so that both IDs land in the correct place.